**Two of the MCP tunnel certificate options both seem to apply to us. Which one wins, and does our Owner care?**

The earlier one wins. For a Claude Enterprise MCP tunnel, work down the list and stop at the first match: **Your own server certificate**, then **Your own CA**, then **Setup token**, which is for cases where neither of the others fits. All three exist to give the stack's proxy, `mcp-proxy`, a server certificate from a certificate authority (CA) that the tunnel trusts.

Your Owner needs the result. The first two options are together called "your own certificates," and with either of them the Owner skips creating a setup token in claude.ai. As the engineer, tell the Owner whether you need one.